General Translation is an AI localization platform built for software teams. It has a connector listed on the Claude marketplace, and once that connector is added, Claude can work with a user's General Translation projects directly from a conversation. The listing describes the purpose as translating and localizing an app, its docs and its files, with Claude uploading content, running translations, managing glossaries and publishing to the General Translation CDN.